As a way to monitor Claude Code, the Claude Code Analytics API is the middle option. The basic Analytics dashboard in the Claude Console (`platform.claude.com/spending/claude-code`) offers less detail than the API does. The OpenTelemetry integration comes with complexity that the API avoids. What the API delivers is programmatic access to daily aggregated usage metrics for an organization's Claude Code users, authenticated with Admin API credentials.